**Troubleshooting: surprising results in the Cookbook RAG end-to-end evaluation**

This entry covers the Claude Cookbook guide "Retrieval augmented generation" (RAG), published July 2, 2024, in which a judge model compares each generated answer with a reference answer. The recorded run had Claude 3 Haiku generating and Claude 3.5 Sonnet judging.

**A half-right answer failed.** That matches the recorded behavior. One reference listed two methods, and the generated answer got the first right but substituted something else for the second. Claude 3.5 Sonnet called this a critical error and marked the answer incorrect.

**An answer with unverified extras passed.** Claude 3.5 Sonnet accepted an added point that the reference never mentioned, because the addition contradicted nothing and the core points were present.

**An answer that omitted context passed.** One question concerned the Prompt Generator tool, which Anthropic introduced on May 10, 2024 to help users create prompts tailored to specific tasks. The generated answer left out surrounding context from the reference, and the judge considered those details supplementary.

**A small wording change passed.** Setting `max_tokens` to 1 in the API request limits Claude's response to a single token. The generated answer said "request body" where the reference said "request", which the judge saw as minor.

**My accuracy differs from the recording.** Expect this on current models. The recorded Level 3 run (summary indexing plus re-ranking) showed a running accuracy of 0.80 after 90 of its 100 questions.

**The run feels slow.** Questions in that stretch took about 5 to 6 seconds apiece. A full run may also meet rate limits, depending on your usage tier.